**My new custom skill version uploaded without errors, so I figure the update is done. Anything left?**

One step remains: send Claude a prompt that needs the capability you just added, and read the answer. In the Claude Cookbook custom skills notebook, the Financial Analyzer skill gains healthcare benchmarks, so the test prompt contains the income statement, balance sheet and market data of a healthcare company and asks for healthcare-specific analysis.

The notebook runs this through its own Python helper, `test_skill`, with the unchanged skill ID, and prints the content blocks of type `text`:

```python
response = test_skill(client, financial_skill_id, healthcare_test_prompt, MODEL)
for content in response.content:
    if content.type == "text":
        print(content.text)
```

`MODEL` defaults to `claude-sonnet-5-5` in that notebook unless `ANTHROPIC_MODEL` is set.